**Q: Checking my understanding of the Zoom plugin's REST API setup: the client ID and client secret are both mandatory, and they come from the same screen?**

Yes on both counts. The REST API environment variables reference in the Zoom plugin, found under `partner-built/zoom-plugin` in Anthropic's knowledge-work-plugins repository, marks `ZOOM_CLIENT_ID` and `ZOOM_CLIENT_SECRET` as required, with no condition attached. `ZOOM_CLIENT_ID` is the OAuth app's identity for API access, and `ZOOM_CLIENT_SECRET` is the OAuth app secret. The reference gives one location for both values: Zoom Marketplace -> OAuth app -> App Credentials. The other three standard `.env` keys are conditional on the OAuth mode or on whether the integration receives events.